**Q: Hi, new admin here. Users sign in to Claude Desktop on 3P from managed laptops, so won't device-code or browser sign-in pass our "managed device" Conditional Access rule anyway?**

A managed laptop isn't enough, because device-based Microsoft Entra Conditional Access policies evaluate a device identity claim, and the sign-in flow has to carry it. Device-code sign-in never does. Browser sign-in carries the claim only when the browser itself is integrated with device identity. Examples are Microsoft Edge signed in with the work account on an Entra-joined Windows device, or a macOS browser with Microsoft's Enterprise SSO integration deployed.

The flow that always carries the claim is the OS identity broker, the native Microsoft sign-in component available on Windows and macOS.